**Mailtrap.io**

Mailtrap.io, according to the listing for the Mailtrap plugin in the Claude marketplace, is "a comprehensive email platform that helps developers and teams test, debug, and deliver emails safely." The listing says that the platform provides two kinds of service: email testing, which it calls the sandbox, and email delivery.